# Configuration review: built-in browser settings for older Claude Desktop 3P devices

An admin submitted this JSON for a bootstrap server. The devices run Claude Desktop on third-party (3P) at a version before 19.28495.0.

```json
{
  "builtinBrowserEnabled": true,
  "builtinBrowserDefaultDomainPolicy": "block",
  "builtinBrowserAllowedDomains": ["docs.example.com", "wiki.example.com"],
  "allowedEgressHosts": ["docs.example.com"]
}
```

**Comment 1: wrong key name for these devices.** Versions before 19.28495.0 ignore `allowedEgressHosts`, so the built-in browser wouldn't be limited to the listed host. Use the key's earlier name, which is also the one required on a Claude apps gateway:

```json
"coworkEgressAllowedHosts": ["docs.example.com"]
```

**Comment 2: allowed domains also remove some confirmations.** Anthropic's site safety check blocks some sites and only flags others for confirmation. With the default `allow` policy, Claude asks the user before each action on a flagged site. This file uses `block`, where a flagged site listed in `builtinBrowserAllowedDomains` can be used without those per-action questions. Make sure that is acceptable for both listed sites. A site that the check blocks outright stays blocked even when listed.

**Comment 3: on switching the egress entries to objects.** The author asked whether the string entry could become an object. The built-in browser doesn't count object entries, so a list holding nothing but objects stops limiting it. If the goal is an all-object list that allows no site in the browser, add the entry `"none.invalid"` alongside the objects. That is not enough once devices reach Claude Desktop 20.12914.0 or later under `block`: `"none.invalid"` doesn't close `docs.example.com` or `wiki.example.com` while they remain in `builtinBrowserAllowedDomains`, so that list has to be emptied too.